**Visibility limits of `developer` and `user`**

The `developer` and `user` roles on a self-hosted Claude Managed Agents server can't see agents, skills, sessions, vaults, or memory stores that someone else created. Such a resource is absent from lists, and requesting its ID gets the same answer as an unknown ID. Those created with the server API key before single sign-on was turned on are hidden too. Neither role can share a resource with another caller or a group.